Clearing protected health information (PHI) from just the Slack channels where Claude answers is not enough for a healthcare organization. By default Claude's keyword search covers each public channel in the connected workspace, so all of them need to stay PHI-free, along with private channels that Claude was invited into. This rule follows from how Claude Tag, the Claude app for Slack, reads a workspace.